**What do the last two phases of `/plugin-dev:create-plugin` actually cover?**

They cover testing and documentation. `/plugin-dev:create-plugin` is the guided, eight-phase workflow for building Claude Code plugins that ships in Anthropic's plugin-dev plugin, in the repository anthropics/claude-plugins-official. Phase 7 is titled Testing & Verification, and its goal is to test that the plugin works correctly in Claude Code; its stated output is a plugin "tested and verified working." Phase 8 is titled Documentation & Next Steps, and its goal is to make sure the plugin is well documented and ready for distribution. The workflow ends with a complete, documented plugin that is ready for use or publication.